`github.com/anthropics/anthropic-cli/v2/cmd/ant` is the Go package path for installing the `ant` CLI, the Claude API's command-line tool, from source. The install needs Go 1.26.11 or later:

```bash
go install github.com/anthropics/anthropic-cli/v2/cmd/ant@latest
```

Go writes the resulting binary to `$(go env GOPATH)/bin`. That directory has to be on your `PATH`, so add it when it is missing:

```bash
export PATH="$PATH:$(go env GOPATH)/bin"
```